**Availability and data handling: two separate questions about the Claude Files API**

The Files API, which stores uploads on Claude Platform and returns a reusable `file_id`, carries two kinds of status. One says where the feature can be used. The other says how stored files are treated. A favorable answer to the first implies nothing about the second.

Availability is given for each pairing of a platform with an API, where the API is either the Messages API or Managed Agents. The model plays no part in separating the pairings, since each one listed covers all models. A developer moving from `claude-opus-4-8` to `claude-opus-5-5` keeps Files API availability, subject to the usual condition that a file referenced in a Messages request be of a type the model supports. Across the four platforms, a single pairing is missing, and it is Managed Agents on Microsoft Foundry (hosted on Anthropic).

That platform shows both questions clearly. Microsoft Foundry (hosted on Anthropic) has exactly one Files API entry: the Messages API, with the status Available for all models. An application there can refer to an uploaded image by `file_id` in an `image` block. A design that depends on mounting uploads in a Managed Agents sandbox finds no corresponding entry.

Data handling, by contrast, is stated for an endpoint, `/v1/files`. The Files API is not eligible for zero data retention (ZDR), and it keeps each file until someone explicitly deletes it or its configured expiration passes. A developer with a ZDR requirement should therefore treat Files API uploads as outside ZDR. The word Available in a platform's entry describes access to the feature and makes no statement about ZDR.